**Q: While setting up Claude Science in our HIPAA organization, how do I keep some staff from getting Chat and Cowork unified?**

**Chat and Cowork unified** goes to everyone with a User, Admin or Owner role, so move those staff to custom roles before turning it on. Give them a custom role with the features they need, set their role to **Custom**, and confirm that none of their custom roles includes **Chat and Cowork unified**.

When an Owner turns the setting on in **Organization settings > Capabilities**, uncheck any custom roles that shouldn't receive it. Make sure the remaining ones include **Chat** and **Code execution and file creation**. Be careful with edits, since changing a role changes it for everyone who has it. Claude Science (beta) is not HIPAA eligible.